Tool use, Agent Skills, the Files API, PDF support, 5-minute and 1-hour prompt caching, and extended thinking were all included when Azure customers gained access to Claude's full Messages API on November 18, 2025. Those customers authenticated with OAuth, and their usage came under Azure billing. Anthropic launched this route to Claude models under the name Claude in Microsoft Foundry.